Claude Fable 5.2 showed a pattern in Anthropic's testing on small coding tasks when the prompt didn't mention who owns the code. The model tended to add to the structure already in place. When it noticed problems near its task, it tended to report them and leave them unfixed. What a prompt states about code ownership therefore matters for Claude Fable 5.2.